Anthropic's Verification Portal receives applications for Enterprise Frontier Safeguards (EFS, in beta) from three platforms: Claude Platform, Claude Platform on AWS, and Claude Models on Google Cloud (Anthropic managed). The portal is the site where companies apply to Anthropic programs. EFS is intended for established organizations whose details Anthropic can confirm in public records, and the review of an application can run for several weeks.